A maintainer of an open-source library gets a report that Claude Code behaves differently for a new contributor than it does for her. She suspects her local settings and considers renaming files to imitate his setup.

Renaming isn't necessary, because the Claude Code CLI flag `--setting-sources` chooses which setting sources load. It takes a comma-separated list drawn from three values: `user`, `project`, and `local`. To load the user and project sources and leave out the local one, she runs:

```bash
claude --setting-sources user,project
```

To test with only the project source, she shortens the list:

```bash
claude --setting-sources project
```

Comparing these launches with a normal one shows her which source accounts for the difference. Some sessions started from this one, through agent view or agent teams, inherit the list.